**Leading and lagging indicators for the feedback loop**

The indicators for Claude's feedback loop, the practice of letting a session verify its own work, are set out in Claude Academy's AI-native SDLC playbook.

- **Leading indicator:** first-pass CI success rate for agent-written changes, which the CI system already supports.
- **Lagging indicators:** review time per pull request (PR), taken from PR metadata, and the change failure rate, taken from an incident tracker.

Review time per PR should fall once the tests catch what reviewers used to catch.